Samir has taken over an immigration clinic from a colleague on sabbatical. He wants to set up the students' AI tools his way, but he suspects she already wrote instructions and doesn't want to lose them unread. The `/legal-clinic:build-guide` skill, part of the legal-clinic plugin in Anthropic's claude-for-legal repository, handles the case where a guide for the chosen practice area already exists at this path:

```
~/.claude/plugins/config/claude-for-legal/legal-clinic/guides/<practice-area>.md
```

It tells the supervisor where the guide is and offers three options: "(a) revise it section-by-section, (b) start fresh and overwrite, or (c) see what's there first". The guide is the file that configures how student-facing skills behave for that area. Samir picks option (c) and reads his colleague's choices before deciding whether to revise or replace them.